**Annotated script: Claude Academy activity by department**

Priya maintains a table that maps employee email addresses to departments, and she wants a count of Claude Academy enrollments per department. An enrollment is one member's record in one course. Her Claude Enterprise organization doesn't have HIPAA readiness enabled, so the Admin API's enrollments endpoint is available to it. Her Python script uses an Enterprise Admin API key with the `read:academy` scope.

```python
import anthropic
from collections import Counter

departments = {"sam@example.com": "Support"}
counts = Counter()

client = anthropic.Anthropic()
enrollments = client.organization.academy.enrollments.list(  # A
    order_by="updated_at", order="asc", limit=1000
)

for enrollment in enrollments:  # B
    if enrollment.actor.type == "user_actor":  # C
        email = enrollment.actor.email_address
        counts[departments.get(email, "Unmapped")] += 1
```

**A.** The oldest change comes first in this order, which lets a later run resume from the last enrollment read.

**B.** Priya wrote no paging code, because iteration in the Python SDK requests more pages as they are needed. The value 1000 sets how many enrollments arrive per page, and the loop can return more than that.

**C.** Actor types can grow, since Anthropic may add new ones. The check comes before any access to `email_address` or `user_id`.

Each item in the response's `data` array offers more than the script uses: `type` (`academy_enrollment`), an `id` like `acen_...`, a `course_id` like `acco_...`, `course_title`, `status` with its `type` (plus `completed_at` in a completed example), `created_at`, `updated_at` and `badge_issued_at`. The response also has `next_page`. If `data` comes back empty, no enrollments count toward her organization.